**My `dict` field (and a colleague's `z.record()`) is always empty**

*Hi all! I put a `dict` field on my Pydantic model for structured outputs with the Claude Python SDK, and it keeps coming back as `{}`. My colleague sees the same thing with `z.record()` in the TypeScript SDK. I thought these were the normal way to ask for a map?*

In your own code they are, but a map type names no keys. The Claude Python and TypeScript SDKs send a `dict` or `z.record()` field as an object with empty `properties`, and `{}` is the only value Claude can return for such an object.

When you know the keys, spell them out: use a nested Pydantic model in Python, or `z.object()` in TypeScript with Zod. When you don't, use an array of items with a `key` and a `value`.